**Q: What do I gain, and what does it cost me, if I render Zoom meeting video myself on Windows instead of leaving it to the Meeting SDK?**

Self-rendering with `IZoomSDKRenderer` and raw data gives maximum control, per the partner-built Zoom plugin's Meeting SDK (Windows) skill in anthropics/knowledge-work-plugins. You can process video with filters, watermarks, overlays and effects, give each participant a separate window, build picture-in-picture, record or stream with effects applied, and use any layout. In exchange, you write more code, because all rendering is yours. Frames arrive as YUV420, so you must convert them to RGB or BGRA for display, and you manage frame buffers and timing. CPU usage is higher if your rendering isn't GPU-accelerated.